**Q: I run phone agents on Bolna. If I add the bolna connector to Claude, I assume Claude can then dial out and kick off call batches for me. Correct?**

No. The bolna connector on the Claude marketplace cannot place calls or start batches. It also cannot purchase phone numbers or spend your balance. What it gives Claude is the ability to manage and review your Bolna voice AI agents. Claude can list your agents and inspect their configurations, review call history and full transcripts, view call batches, check your account info and wallet balance, and create or update agents. Batches and balance are therefore visible to Claude through the connector, but it has no means to launch a batch or draw on the wallet.